Finding out what task a workflow first assigned to a particular worker means opening that worker's own event stream. In the Claude Managed Agents beta, a dynamic workflow run does its work in threads, each with an isolated context, and gives each one a first input. On the stream belonging to the thread, that opening input shows up as an `agent.thread_message_received` event.